A pottery teacher films her wheel with more than one camera, and students sometimes ask to control the camera. Rafael, who writes the studio's Linux software, needs the events for both. The Zoom Video SDK for Linux puts them in `IZoomVideoSDKDelegate`, its C++ callback interface, and the API reference in the partner-built Zoom plugin (anthropics/knowledge-work-plugins) shows these signatures:

```cpp
// Camera Control
virtual void onCameraControlRequestResult(IZoomVideoSDKUser* pUser, bool isApproved) = 0;
virtual void onCameraControlRequestReceived(IZoomVideoSDKUser* pUser,
                                           ZoomVideoSDKCameraControlRequestType requestType,
                                           IZoomVideoSDKCameraControlRequestHandler* handler) = 0;

// Multi-Camera
virtual void onMultiCameraStreamStatusChanged(ZoomVideoSDKMultiCameraStreamStatus status,
                                             IZoomVideoSDKUser* pUser,
                                             IZoomVideoSDKRawDataPipe* pVideoPipe) = 0;
```

An incoming request reaches `onCameraControlRequestReceived` with the user, a request type and a request handler. The outcome of a request reaches `onCameraControlRequestResult` with the user and the boolean `isApproved`. For multiple cameras, Rafael gets a status, the user and `pVideoPipe`, an `IZoomVideoSDKRawDataPipe*`, which is the SDK's raw data pipe for video and share.